**Why does my compaction response show zero tokens?**

*My usage logger reads `usage.input_tokens` and `usage.output_tokens`. On a Claude API compaction call both came out 0. Where did the token counts go?*

Look inside `usage.iterations`. Anthropic's sample response for on-demand compaction (beta header `compact-2026-09-04`, model `claude-opus-5-6`) shows the same pattern:

```json
"usage": {
  "input_tokens": 0,
  "output_tokens": 0,
  "iterations": [{ "type": "compaction", "input_tokens": 144, "output_tokens": 276 }]
}
```

Both top-level counters are 0 in that sample. The tokens for the summarizing work sit in an `iterations` entry whose `type` is `"compaction"`, which has `input_tokens` and `output_tokens` fields of its own, here 144 and 276. A logger limited to the top-level fields would miss those numbers.